Aaron Linsky, CTO - AI/ML at Bridgewater Associates, described the asset management firm's planned tool in Anthropic's September 2023 announcement: "Claude is the highly capable model behind our upcoming Investment Analyst Assistant on Amazon Bedrock, which is able to take basic instructions, generate Python code, work through errors, and output charts and tables much like a first or second-year analyst would". The assistant was being created to support junior members of Bridgewater's team.